While building an MCP server for a bakery chain, Mireille looks for the place to register a title, a help text and input fields for the saved message that store managers will send Claude. Such a saved message is called a prompt, and the MCP Python SDK takes all three things from the function she marks with `@mcp.prompt()`:

```python
@mcp.prompt()
def draft_flour_order(day: str) -> str:
    """Draft the flour order. Give the day as a date like 2027-03-01."""
    return f"Draft a flour order for delivery on {day}."
```

The function's name, `draft_flour_order`, becomes the prompt's name. The docstring, which is the text in triple quotes, becomes the prompt's description. The parameter `day` becomes an argument, an input that a person fills in each time the prompt runs. To change what the prompt is called or how it is described, Mireille edits the function name or the docstring.